A physician leading a Phase 3 drug trial has a few side questions she would like to examine in the data. She hopes an interesting result might later help prove the drug works when it goes up for registration.

The NIH/FDA clinical protocol template used by the clinical-trial-protocol skill in Anthropic's anthropics/healthcare GitHub repository rules that out. Section 9.4.9, Exploratory Analyses, states: "Exploratory analyses cannot be used as confirmatory proof for registration trials." The same instruction adds that all planned exploratory analyses should be specified in the protocol. Her side questions still belong in the document. She lists each planned exploratory analysis under 9.4.9, in place of the `<Insert text>` placeholder, and does not count any of them as confirmatory evidence for registration.